Kenji's footwear marketplace has stored dozens of details about each returning shopper, and he must decide which ones the assistant sees on a given message.

Anthropic's "A guide to the anatomy of effective commerce agents" (September 2, 2026) recommends reading memory in three layers:

- **Always in context:** a small fixed set that nearly every request depends on, such as a shopper's default store and fulfillment preference, or an operator's store and role.
- **Pre-fetched per turn:** facts pulled from the same signals that pre-load a skill. A shoe search pulls sizes and brand preferences.
- **Behind a lookup tool:** everything else.

Placement matters for prompt caching. Memory is per-user context, so all of it goes in the session segment of the request, below the global cache breakpoint that ends the system prompt and tool definitions shared by every session.